**Seeing Cowork tool calls and approvals in your SIEM**

Security teams that want to see which tools Claude Cowork called, which files it accessed, and what humans approved can receive those events, among others, in the SIEM and observability tools they run. An owner on a Team or Enterprise plan can stream them there through OpenTelemetry. For compliance purposes, audit logging is still a separate matter, because this event stream doesn't take its place.